Each morning a crossword app sends Claude the day's puzzle PDF so that solvers can ask for hints. Its C# developer tracks outdated uploads in a spreadsheet and would rather have each one lapse after 24 hours.

The Claude Files API accepts an expiry at upload. With Anthropic C# SDK 12.41.0 or later and no beta header:

```csharp
FileMetadata temporary = await client.Files.Upload(new FileUploadParams
{
    File = new BinaryContent
    {
        Stream = File.OpenRead("doc.pdf"),
        FileName = "doc.pdf",
        ContentType = new("application/pdf"),
    },
    ExpiresInSeconds = 86400,
});
```

The 86,400 seconds run from the upload and can't be changed later, and a hint request that references the expired puzzle fails. Expiry is not a guaranteed-deletion control. Anyone who plans to rely on it for data handling should first read File expiration at `https://platform.claude.com/docs/en/build-with-claude/files.md`.